`init-firewall.sh` is the firewall script in the Claude Code reference dev container, stored in the `.devcontainer` directory of the `anthropics/claude-code` repository. It restricts the container's outbound network traffic to the destinations that the script allows. A firewall inside a container needs extra permissions, so the reference configuration grants `NET_ADMIN` and `NET_RAW` through `runArgs`. Claude Code itself requires neither the script nor those capabilities, and your own network controls can replace them.